# A conversation about credentials before upgrading self-hosted Claude Managed Agents to 0.20.0

*A platform engineer and her colleague are planning a move from 0.18.0.*

**Noor:** We archived a batch of vaults last quarter. Those secrets are gone, right?

**Tomas:** Not necessarily. Secrets from vaults or credentials archived before 0.20.0 can remain in the database or the secret manager. We have to delete them, and either before or after the upgrade works.

**Noor:** What about the live ones?

**Tomas:** Earlier releases could expose secrets, so we need to check which to replace. And since we're on Kubernetes, we should verify that pings are blocked. Certain network plugins let them slip past network policies, and a sandbox might send data out that way.

**Noor:** The database password travels in our connection strings. Any risk?

**Tomas:** An impostor host can collect it. Every string with a password needs `sslmode=verify-full` or `require_auth=scram-sha-256`.

**Noor:** I'd pick the second.

**Tomas:** Only if the database supports SCRAM authentication, and our pooler does too. Otherwise it doesn't work. The Docker Compose stack's own string needs no change, so the test stack's default can stay.

**Noor:** Last one. Our internal tool reads session metadata from headers to decide who's calling.

**Tomas:** Then we trim the `developer` role. In 0.20.0 a `developer` can set that metadata to pose as another person. The same applies to services trusting metadata in agent tokens. Only people we trust keep the role.